Tom coordinates shifts at a warehouse and has never signed up for Claude. His team's channel has Claude in it, and he watches colleagues get answers there. Assuming that he would need his own login and maybe a subscription, he sends his questions to a coworker and asks her to post them for him.

Under the default setup, Tom can ask for himself. With Claude Tag, a person does not need a Claude account by default to tag Claude in a channel, and the work is covered by the organization. He types `@Claude` followed by his question in the channel, the same way as his colleagues do. The tools connected to that channel work the same for everyone who asks there, so Tom's request can draw on the same connected tools as his coworker's.